An operations associate at an advisory firm spends much of each week gathering numbers and client history for the advisors he supports. He has heard that his firm may add an Orion integration to Claude and asks whether it is meant only for the advisors themselves.

It is meant for him too. Orion describes the Orion plugin for Claude as built for three groups: advisors, advisory teams and operations staff, specifically those "who want less time assembling information and more time advising." The plugin links Claude to Orion Connect, Orion's portfolio accounting solution, and to Redtail, Orion's CRM. Orion names the chores it is meant to replace: pulling reports, cross-referencing systems and reconstructing context before every client touchpoint. According to Orion, advisors and their teams can simply ask Claude instead.